A chief of staff must tell the board whether the company's AI rollout is paying off, and the dashboard in front of her shows only rising usage. Anthropic's article on how Slack builds human-agent teams calls for measuring outcomes, not activity. Jaime DeLanghe, Slack's Chief Product Officer, has grappled with measuring productivity since her early days there. Sending more messages, she says, might not mean people are getting more out of Slack: "More messages can mean people can't find what they need, or can't say what they mean the first time." The article says measuring the value of AI looks quite similar, and simple metrics don't do the job. Token usage tells you the lights are on, which is important to know but not sufficient, so the usage chart alone can't answer the board's question.